Edits to the scope of AI security server inspection leave a record in Claude Enterprise. Switching the Inference hooks **Inspect** setting, or changing the inspected roles, is written to the organization's Activity Feed. Adding or removing an excluded role, which only someone with identity management permission can do, is written there as well, in the form of a role permission change. The activity names to look for in that case are `rbac_role_permission_added` and `rbac_role_permission_removed`.